**Permissions, hooks, sessions and MCP servers in the Claude Agent SDK**

Four features extend an agent built with the Claude Agent SDK in Python or TypeScript:

- **Permissions** control what the agent can do and when it needs approval.
- **Hooks** run your custom code before or after tool calls.
- **Sessions** support multi-turn agents that maintain context.
- **MCP servers** connect the agent to databases, browsers, APIs and other external systems.

These are the next steps after a first working agent, for adding capabilities and tailoring it to your use case.